Reply.io MCP for Claude is a Claude marketplace plugin for running Reply.io outreach, and its listing names the tools it provides. Those related to outreach sequences include the nine below, whose names refer to steps, contacts, archiving, schedules, email accounts, ownership, status and performance comparison.

```
reply_add_sequence_steps
reply_add_contact_to_sequence
reply_archive_sequence
reply_assign_schedule_to_sequence
reply_assign_email_account_to_sequence
reply_assign_email_account_to_sequence_contacts
reply_change_sequence_owner
reply_change_status_in_sequence
reply_compare_sequence_performance
```